**Our Activity Feed poller already works. What extra auth do we need to add transparency log checks to it?**

None. The Access Transparency transparency log is read through the Compliance API with the same key and scope that your poller uses for the Activity Feed: a Compliance Access Key with the `read:compliance_activities` scope. The log is part of Access Transparency, which is available to eligible customers, and Anthropic maintains it once that feature is enabled for your organization. The transparency log is in beta, so both its endpoints and its response shapes can change during the beta. Plan for that when you write the parsing code, since it may need updates.